**Q: Writing a runbook for a teammate. What's the exact click order for registering and testing an AWS KMS key in the Claude Console?**

For customer-managed encryption keys (CMEK) on Claude Platform, start at **Encryption keys** on the Data retention page:

1. Click **Add key**.
2. Enter a **Display name**.
3. Select **AWS KMS** and click **Continue**.
4. Check that the key policy contains the **Organization ID for the key policy** shown in the dialog.
5. Paste the key ARN into **KMS key ARN** and click **Add**.
6. In the **Encryption keys** list, click **Verify** next to the key.

The last click tests the key, and **Connected** appears when it passes. Attaching the key to a workspace is a later step, and that one can't be undone.